Writing a report on her agency's agents, Luciana, a DevOps consultant, expects every option for fetchable links to come with a list of tools. Two of the options turn out to have nothing inside them, and she suspects her configuration is missing data.

Nothing is missing. She is reading a Claude Managed Agents agent through the `anthropic_beta_agent` data source of the Anthropic Terraform provider, in public beta. Under `tools.agent_toolset_20260401.configs.web_fetch.url_sources`, the blocks `client_tool_results` (custom tools) and `server_tool_results` (web_search and web_fetch) offer four attributes. Two of them, `all` and `none`, have empty nested schemas with no fields: "all" leaves out no tool's results, and "none" allows no tool's results.

A `tools` list appears only in the other two. `except.tools` names tools whose results do not contribute URLs, and `only.tools` names tools whose results do. Luciana's report should look for tool names in `except` and `only` alone.